Once a Claude multiagent harness spreads over more than one machine, its journal has to handle concurrent writers safely, and it also has to outlast a restart of the process. The Python orchestration mode example for the Claude API is deliberately small and keeps its journal in a JSON file on the local machine. Developers moving to real workloads typically swap that file for a store with both properties while leaving the journaling pattern as it was. The upgrade goes by the name durable journaling.